Robust validation mechanisms, reliable support for code generation and effective creative text for copywriting were the three needs of a digital marketing company comparing several AI models. The company, Advolve, ended up choosing Claude. According to co-founder João Sobreira, Claude consistently did better than the alternatives in Advolve's LLM (large language model) evaluator testing. Anthropic's customer story records this claim without identifying which Claude model was tested.